**Emptying a setting can enable a feature**

A developer might expect that blanking out a delegation setting would disable it. On an agent in the Claude Managed Agents beta, blanking one entry of the `multiagent` block puts that entry back to its default, and dynamic workflows (one way an agent hands work to other agents) are on by default. In the Python SDK, passing the following argument to `client.beta.agents.update` turns them on:

```python
multiagent={"type": "multiagent_20261001", "workflows": None}
```

The `None` on `workflows` is sent as `null`, which is the reset value.